**Q: More of my clients' money is going into private markets these days. Is there a firm working with Claude on that side of the portfolio?**

A: iCapital addresses private markets in its statement on Anthropic's Claude for Financial Advisors page. It says that as private markets become a larger part of client portfolios, advisors need easier ways to navigate complexity. iCapital describes itself as combining a comprehensive marketplace with the data and infrastructure to manage specialized investments. Connecting that data through Claude, according to iCapital, "helps turn investment intelligence into actionable insights."